Tomasz maintains a library-catalog agent and has been told to lower its spending. Before he changes anything, he needs to know which part of each request is expensive.

The Claude Messages API reports this on every response. In Python, print `usage.input_tokens` each time a response comes back:

```python
resp = client.messages.create(...)
print(resp.usage.input_tokens, "input tokens")
```

He then compares an early request with a late one. The first request carries only what every request sends: tool definitions, system prompt and question. Later ones add tool calls and their results, so the difference shows what grew.

A Claude Academy demo recorded in September 2026 on Claude Sonnet 5 (`claude-sonnet-5`) used a classic loop, where each response asks for one tool call. Request 1 carried 606 input tokens. Request 37, with 36 earlier tool results, carried 47,905. Results may differ on newer models.